Step 6, "Hand off", closes the LOAD-CLAIMS.md onboarding guide in the fraud-detection skill of Anthropic's anthropics/healthcare repository. Claude prints the absolute path to the DuckDB database that holds the payer's mapped claims:

```
~/.claude/data/healthcare/fraud-detection/data-cache/corpus.duckdb
```

The main skill then resumes with `corpusDb=<that path>`, so the printed path becomes the value of `corpusDb`.